**Quickest way to enable the egress gateway on the Docker Compose stack for self-hosted Claude Managed Agents?**

Append two lines to `.env` and bring the stack up. Work in the directory that contains `docker-compose.yml`:

```bash
echo 'CMA_EGRESS__ALLOWED_HOSTNAMES=api.github.com' >> .env
echo 'COMPOSE_FILE=docker-compose.yml:docker-compose.egress.yml' >> .env
docker compose up --build -d
```

`CMA_EGRESS__ALLOWED_HOSTNAMES` names the hosts that the gateway may connect to; separate several with commas. `COMPOSE_FILE` loads the gateway's own Compose file alongside the main one. From then on, sandboxes reach the internet only through the gateway (`cma-egress`), so the host list has to hold exact public hostnames for everything your agents' commands download from.